Safety Cases and flagged messages each carry a credential rule of their own in the Compliance API. A Console Admin API key (`sk-ant-admin01-...`, created in the Claude Console) works for Safety Cases on one condition: it was created while the Safety Cases API was available. Flagged messages are read without a key of either type. That operation uses an access token in place of a Compliance Access Key or a Console Admin API key.